**Q: Honestly, I have no idea what these chatbots can and can't do. Sometimes I expect too much, sometimes too little. Where can I get a realistic picture?**

The Claude Academy course "AI capabilities and limitations" is aimed at that gap. It helps you build an accurate mental model of what large language models can and cannot do.

The course covers five topics: next-token prediction, knowledge, working memory, steerability, and context limits. It sits among the AI Fluency courses, which teach mindsets and mental models meant to hold up as models and features change. Like the other courses at Claude Academy (academy.claude.com), it is free and comes from Anthropic's education team.